Yesterday a developer at a real-estate listings firm published its OAuth app for review and left the connectors out. Today they want Claude to offer account creation through those connectors when the app is approved.

It may still be possible. For sign-up from your connector, part of signing in with Claude (a Beta Service), **Submit for review** might be available under **Connectors** on the app's **Settings** tab while the app is in review. Using it adds the connectors to the same review. The developer must be in the organization's default workspace in the Claude Console, because a request from another workspace fails.

The remaining duties match those for including connectors at publish time: test each connector first, show the Claude sign-in button to everyone as soon as the app is **Active**, and check each connector's status.